**Q: Is it true that most of the human effort in one of these Claude Code migrations comes at the start? And how do you track progress afterward?**

That matches Anthropic's July 2026 best practices, which say to front-load the human hours. The rulebook, which defines how code gets translated, and the stress test, a mini-migration that checks those rules, are the most time-consuming parts. Everything after is mostly queues burning down. For tracking, Anthropic says to make the work queue mechanical and resumable, with "done" meaning "the output file exists on disk." A batch script checks for translated files and rebuilds the queue from disk every time, so the migration can resume by construction.